**Finding which workspace served a Claude API request**

An application may hold several credentials and need to tell which workspace a given request resolved to. The Claude API answers this in the response headers, where it reports a `wrkspc_`-prefixed workspace ID. This works for API keys and for access tokens, and it includes the case where the workspace is the organization's default one. The header to read is `anthropic-workspace-id`, available since August 11, 2026.